`UserPromptSubmitHookInput` is the TypeScript Agent SDK input for the `UserPromptSubmit` hook event. Its required field is `prompt`, a string. It may also carry `session_title` and an `attachments` array, in which every item has a `type` of `"image"` or `"document"` and can add `media_type` and `file_path`. The `attachments` field requires Claude Code v2.1.348 or later.

```typescript
type UserPromptSubmitHookInput = BaseHookInput & {
  hook_event_name: "UserPromptSubmit";
  prompt: string;
  session_title?: string;
  attachments?: {
    type: "image" | "document";
    media_type?: string;
    file_path?: string;
  }[]; // requires Claude Code v2.1.348 or later
};
```